Reasoning between tool calls is permanently enabled for an agent running on Claude Platform's Managed Agents. The cause is a chain of two facts: the product sets adaptive thinking, and adaptive thinking includes the ability to think about a tool result before the next step. That included ability is interleaved thinking, whose status in Managed Agents is "always on."